SemVer 2.0.0, the semantic versioning specification, is what the Anthropic Go SDK for the Claude API generally follows, and backward compatibility is taken seriously so that upgrades go smoothly. The word "generally" leaves room for exceptions. One of them covers backward-incompatible changes that aren't expected to impact the vast majority of users in practice: those may be released as a minor version.